**Growing a hill-climb state file from minimal to full**

How little can `_state.json` contain? In the `/claude-api hillclimb` loop, which tunes a Claude-powered app against a fixed eval, this one file carries the loop's state and the report's configuration. The smallest valid version lists only the split, meaning which cases are studied while iterating (train) and which measure the result (test):

```json
{ "train_ids": ["case_01", "case_02"], "test_ids": ["case_03", "case_04"] }
```

With nothing else present, the report works out its metrics and performance columns from the result data.

**Adding display control.** `metrics` and `perf_fields` replace that inference:

```json
"metrics": [
  {"id": "quality", "kind": "judge"},
  {"id": "pass",    "kind": "binary", "label": "Pass"}
],
"perf_fields": [
  {"id": "cost_usd", "label": "Cost", "unit": "$"}
]
```

Here `pass` becomes the headline even though it is listed second, because the earliest `binary` metric takes precedence. Without any `binary` entry, `quality` would lead as `metrics[0]`. Arrange the list with that rule in mind.

**Adding the objective.** `goal` states what is being optimized, which way it should move and what must not slip:

```json
"goal": {"target": "cost_usd", "direction": "lower", "hold": ["pass"]},
"best": {"round": 1, "test_score": 0.70}
```

The target can be a metric or a perf field. `best` is judged against this goal, so the round with the highest headline pass rate does not automatically win; this loop is looking for lower cost while `pass` holds.

**Reading the round number.** Counting starts at 0 for the baseline. The `"round": 1` above points to `v1/`, the first variant with a change applied.